**Which srt settings take the literal object form**

The four filesystem lists of Anthropic Sandbox Runtime (srt), `denyRead`, `allowRead`, `allowWrite` and `denyWrite`, accept an object that marks a path as literal, meaning it is never read as a pattern. The `credentials.files` setting does not take this form. The object's shape is strict: one that lacks `"literal": true`, or that carries any other key, is rejected.

```json
"denyRead": [{ "path": "/work/*.env", "literal": true }]
```